**New Claude Tag admin here. What's the checklist for making sure only one Slack channel can use a credential?**

There are three steps.

1. Apply the credential to that channel and nowhere broader, so not to the workspace or all of Slack. The first credential added for a service on the **Claude's connectors** tab applies in all of Slack on save, so avoid that route.
2. Keep the channel private. Access on a public channel reaches anyone who joins and can carry over to public code channels, meaning channels dedicated to one piece of work, started from it.
3. Check the channel's **Claude's access** table, which lists the access that reaches the channel.